`pptx` is the skill ID of an Anthropic Agent Skill, a pre-built folder of instructions, scripts, and resources for presentations. The Python call below gives it to `claude-opus-5-6`. The Skill is named in `container`, and `tools` carries the code execution tool that Skills require.

```python
client = anthropic.Anthropic()

response = client.messages.create(
    model="claude-opus-5-6",
    max_tokens=4096,
    container={
        "skills": [{"type": "anthropic", "skill_id": "pptx", "version": "latest"}]
    },
    messages=[
        {"role": "user", "content": "Create a presentation about renewable energy"}
    ],
    tools=[{"type": "code_execution_20250825", "name": "code_execution"}],
)
```